A developer at a furniture retailer is building a returns-handling agent and wants a quick model to do the legwork while a stronger one weighs in on tricky cases. She is unsure where each model's ID goes.

The advisor tool (beta header `advisor-tool-2026-03-01`) does this in a single Messages API request that carries two `model` fields. The top-level one names the executor, which performs the task. The one inside the tool definition names the advisor, which the executor consults for guidance mid-generation:

```json
{
  "model": "claude-sonnet-5-6",
  "tools": [
    {"type": "advisor_20260301", "name": "advisor", "model": "claude-opus-5-5"}
  ]
}
```

In this fragment, Claude Sonnet 5.6 executes and Claude Opus 5.5 advises, a supported combination. The API checks the two IDs together. An unsupported combination is rejected with a `400 invalid_request_error` whose message names both models in the pair.